The deploy log at a solar-panel monitoring company shows a `400` from the step that sets which repositories Claude can work on from Slack. Yesterday someone renamed `acme/inverter` to `acme/inverter-service`.

That step calls Update Bundle Repositories in the Claude Tag API, a beta open only to Claude Enterprise organizations, which sets the repository lists of a Bundle (a set of access attached to Slack channels or workspaces). A list that names a renamed repository fails with `400` and the code `repository_renamed`. A repository transferred to another connected GitHub organization can produce the same error.

Nobody needs to search GitHub for the new name. The field `error.details.current_names` maps each former name to the current one. The team swaps in the current name and resends:

```json
{"repositories": ["acme/inverter-service"]}
```